Which terminal type was in use, and which workspace paths? Claude Enterprise admins asking this will find no answer in Compliance API session transcripts, local or remote, because host and device metadata is outside what those endpoints return. The same gap covers token usage and cost. For Cowork and Claude Code, the option that reports the device details together with tokens and cost is OpenTelemetry logging. When only token and cost figures are needed, they can also be obtained from the Claude Enterprise Analytics API.